# Briefing: peer comparison in the earnings-preview-beta report

S&P Global's earnings-preview-beta skill, published in the partner-built plugins of anthropics/financial-services, sets the subject company against its competitors in Figures 6, 7 and 8 of its HTML report template.

**Relative performance (Figure 6).** `createCompPerfChart` divides each ticker's prices by that ticker's first value and multiplies by 100, so the series are indexed to 100. With the template's sample data, WMT's 170.5 and 172.3 become 100 and about 101.1, while TGT's 142.0 and 138.5 become 100 and about 97.5. The dataset marked `isSubject: true` gets a solid line of width 3, and competitors get dashed lines of width 1.5.

**Valuation ranking (Figure 7).** `createPEChart` orders companies from highest to lowest LTM P/E (last-twelve-months price-to-earnings) and draws horizontal bars through `indexAxis: 'y'`. The subject is navy and peers are light blue.

**The numbers behind the figures.** The appendix derives LTM P/E by dividing the current stock price by Q1 + Q2 + Q3 + Q4 earnings per share. Every input is a hyperlink to its own appendix row, and the result is marked as calculated from S&P Capital IQ data. Year-to-date return, a column in the Figure 8 table, is (current price − Dec 31 close) / Dec 31 close, worked out from S&P Capital IQ daily prices.

**Constraint.** The two peer charts come from a fixed set of six Chart.js helpers, the other four being `createRevEpsChart`, `createMarginChart`, `createRevGrowthChart` and `createAnnotatedPriceChart`. The template instructs that only these functions be used, that they not be rewritten, and that no custom inline Chart.js code be written.